On Monday morning, a freelance web developer named Tomás wants to carry on with the checkout bug that he and Claude Code were tracking on Friday. His habit has been to paste a summary from a notes file into a new conversation, and details get lost each time.

Claude Code's `/resume [session]` command reopens the earlier conversation itself. If Tomás knows the conversation's ID or name, he passes it as the argument. If he can't remember either, he runs the command alone and chooses from the session picker.

```
/resume checkout-bug
/resume
```

The picker also includes background sessions, which are sessions detached from the terminal to keep running, for example with `/background`. Each of these is marked with `bg`, so he can tell them apart. Typing `/continue` works too, since it is an alias of `/resume`.